**How to revise a tool definition partway through a Claude API conversation**

A tool definition is the name, description and input schema that Claude reads before calling a tool. The `tools[]` array that holds these definitions sits at the very front of the prompt prefix, so a long conversation should leave it untouched. The beta header `inline-tools-2026-09-15` provides another route: append a `{"role": "system", ...}` message to `messages[]` containing a `tool_addition` block that carries the new definition by value.

```python
messages.append({"role": "system", "content": [
    {"type": "tool_addition", "tool": {
        "type": "tool_definition",
        "definition": {
            "name": "get_weather",
            "description": "Get weather. Call this when the user asks about current conditions.",
            "input_schema": {"type": "object",
                             "properties": {"city": {"type": "string"}}},
        },
    }},
]})
```

From that message onward, this version of `get_weather` takes the place of the earlier one with the same name. Keep sending `tools[]` exactly as it was on the first request. In the Python SDK and the other Claude SDKs, these blocks are typed on `client.beta.messages`, so make the call through that namespace.

Check two conditions first. The by-value form is offered on the Claude API, Claude Platform on AWS, Claude Models on Google Cloud (Anthropic managed) and Microsoft Foundry. The model must also support mid-conversation tool changes: Claude Opus 5.6, Claude Sonnet 5.6 and Claude Haiku 5.5 are among those that do, and Claude Sonnet 5 does not.

There is one exception by tool type. While the beta lasts, the computer use and browser use tools cannot be supplied through a `tool_definition`. Declare those in `tools` and bring them in with a `tool_addition` whose `tool` is a `tool_reference`, which names the tool instead of defining it.